**Our project needs a database client that Claude doesn't seem to have when I hand it tasks from Slack. How do I get it installed?**

Add the install commands to the `CLAUDE.md` file at the root of your repository. Every Claude Tag session runs in an isolated sandbox that has a standard set of preinstalled tools, and something like a database client or a language runtime may fall outside that set. After Claude clones the repository, `CLAUDE.md` loads on the next turn, and Claude runs the commands when its work needs the tool. Anyone with write access to the repository can make this edit, and it reaches every session that works in the repository, from any channel.